Returning your client tool results can also trigger work on the Claude API's side. Suppose Claude asked for a tool that your code runs and, in the same response, directly called a server tool whose result hasn't appeared. You reply with only `tool_result` blocks in the user message and an identical `tools` array. On that request the API runs the outstanding call, and its result block opens the next response. The call being completed is the one recorded in the earlier `server_tool_use` block.